What customers want, which parts of a product they dislike and how their sentiment shifts over time can all be summarized by AI, according to Yasser Elsaid. His company, Chatbase, learned that AI could surface such sentiment and product feedback insights alongside answering routine inquiries by being the first customer of its own support platform, as Anthropic's case study recounts.